**Workflows and huddle notes with Slack's AI**

Building a workflow and producing detailed meeting notes from a huddle are two tasks that Slack users can get AI help with inside the platform. In both, the AI serves as an intelligent assistant, with Claude models enhancing it. Anthropic's customer case study on Slack groups these two uses under the label Productivity-Boosting Tools.